**Does disabling auto-update in the Claude Science desktop app freeze the version on our Macs?**

No. This setting in config.toml, the per-member settings file, only turns off the background check for updates:

```toml
[update]
auto_update = false
```

Members remain able to check for an update and install it from inside Claude Science. On a Mac, the app opens either in a browser tab or in its own window, and an update a member installs can switch it to its own window, so the key doesn't prevent that switch. Where a Mac already uses the own-window form, the key needs version 0.1.69 or later. The standalone app has since closed (access ended December 16, 2026, or January 8, 2027 for Enterprise); Claude Science is now in Claude.